# Design note: an activity indicator for Managed Agents sessions

**Goal.** Show operators what a Claude Managed Agents session (beta Claude API) is doing, using only events from its event stream.

**Layer 1: session state.** The main badge follows four status events.

- `session.status_running`: "Working". The agent is active.
- `session.status_idle`: "Waiting". The agent has paused for user input.
- `session.status_rescheduled`: "Recovering". The session is coming out of an error state and is rescheduled for execution.
- `session.status_terminated`: "Ended". This covers both errors and completion, so the badge does not label it a success.

`BetaManagedAgentsSessionErrorEvent` signals a problem during execution and goes to a separate alert list.

**Layer 2: activity detail.** A secondary line shows finer progress. `span.model_request_start` and `span.model_request_end` bracket each model request, from initiation by the agent to completion. `agent.thinking` shows forward progress through extended thinking. Its fields are limited to `type`, `id` and `processed_at`, so the line displays its timestamp and no text. `agent.thread_context_compacted` adds a timeline marker for context summarization.

**Layer 3: outcome evaluation.** After `span.outcome_evaluation_start`, the indicator relies on `BetaManagedAgentsSpanOutcomeEvaluationOngoingEvent`, a periodic heartbeat that separates an evaluation still at work from one that is stuck. At `span.outcome_evaluation_end`, it records the verdict and the aggregate token usage. On `needs_revision` the evaluation panel stays open for the next cycle. On `satisfied`, `max_iterations_reached`, `failed` or `interrupted` it closes, because those verdicts are terminal.

**Rejected option.** Driving the indicator from status events alone would not show whether a long evaluation is progressing.